**Decision guide: planning a Zoom meeting embed with Component View**

These questions follow `zoom-meeting-sdk-web-component-view`, a skill in the partner-built Zoom plugin in Anthropic's `knowledge-work-plugins` repository. It covers Zoom Meeting SDK Web Component View, which offers embeddable meeting components through a Promise-based API. The skill is marked `user-invocable: false` and responds to trigger phrases such as "custom meeting ui", "zoomapproot", "zoommtgembedded" and "meeting sdk component view".

**Is the product built around a real Zoom meeting?** If it is a custom web UI around a real meeting, the skill names itself the correct choice. It tells Claude to route to the Zoom Video SDK only when the user is building a non-meeting custom session product.

**Will the page load the SDK from the CDN?** If so, include `react.min.js`, `react-dom.min.js`, `redux.min.js`, `redux-thunk.min.js` and `lodash.min.js` from `https://source.zoom.us/{VERSION}/lib/vendor/`. After them, add `https://source.zoom.us/zoom-meeting-embedded-{VERSION}.min.js`.

**Which resolution is wanted?** In `client.init()`, the method that sets up the client, 720p is governed by `enableHD`, which is `true` unless changed. For 1080p, set `enableFullHD`, which starts as `false`.

**Should media fixes and cleanup be automatic?** Turn on `patchJsMedia` to auto-apply media fixes and `leaveOnPageUnload` to clean up when the page unloads. Both default to `false`.

**Does the video area need its own size or behavior?** Use `customize.video`, which takes `isResizable`, `popper.disableDraggable` and `viewSizes`, with a `width` and `height` for each of the `default` and `ribbon` views.

```javascript
await client.init({
  zoomAppRoot: element,
  enableFullHD: true,
  customize: {
    video: {
      isResizable: true,
      viewSizes: {
        default: { width: 1000, height: 600 },
        ribbon: { width: 300, height: 700 }
      }
    }
  }
});
```